**Q: We're behind a sluggish proxy on an older Claude Code build, from before v2.1.328, and keep seeing "Request timed out". In what order should I try fixes?**

With a slow network or proxy on a version before v2.1.328, work through these steps:

1. Raise `API_TIMEOUT_MS`, the request timeout in milliseconds, above its default of `600000`.
2. If requests still time out, update Claude Code to v2.1.328 or later, then set any environment variable that the next timeout message names.
3. If you can't update, set `API_FORCE_IDLE_TIMEOUT` to `0`:

```bash
export API_FORCE_IDLE_TIMEOUT=0
```

Run `claude --version` to confirm which version you have before you start.